Fergal Reid, VP of AI at the customer service software company Intercom, described what happens to support staff after a business adopts Fin, Intercom's Claude-powered AI agent for customer support. "When people deploy Fin, they don't do layoffs," he said in the Claude customer case study on Intercom. By his account, the customer service team instead "moves up the value chain, doing things they couldn't do before." The statement is Reid's own characterization of the businesses that deploy Fin.